Two million characters of text should fit in 1M tokens on current Claude models, going by the estimate of about 2.5M Unicode characters per 1M tokens. Counted in words, that capacity is roughly 555k. An older figure of around 750k words per 1M tokens would overstate the room, because it describes models released before the change, and 200k tokens is separately estimated at roughly 150k words. The dividing line between the 555k and 750k estimates is the tokenizer that was introduced with Claude Opus 4.7.